Everything a hotel chain's concierge chat sends to Claude passes through one shared request template, written when the assistant reasoned before every reply. A developer clones the template for a tiny endpoint that classifies guest messages as housekeeping, dining or front desk, and tells Claude Sonnet 5.5 to answer right away. The new endpoint returns a 400 error on its first call.

The cloned template still includes `block_binding`, a field of preserved thinking. That field conflicts with turning off thinking: a Messages API request that sends it with thinking off returns a 400 error. Dropping the field from the classifier's request removes the conflict, and `thinking` then holds only its type:

```python
response = client.messages.create(
    model="claude-sonnet-5-5",
    max_tokens=1024,
    thinking={"type": "between_tools"},
    messages=[{"role": "user", "content": prompt}],
)
```

Claude Sonnet 5.5 takes `between_tools` only at `high` effort or lower. Thinking block clearing should be left out as well, since it causes the same error.